Decide the destination first when you hold a Model Context Protocol (MCP) resource from your own client: a message or an upload. The Anthropic SDK's client-side MCP helpers cover both, and each takes the resource as its argument. For a file object to upload, call Ruby `Anthropic::Mcp.resource_to_files`, PHP `BetaMcp::resourceToFile`, Java `BetaMcp.mcpResourceFiles`, Go `mcp.ResourceToFile`, C# `BetaMcp.ResourceToFile`, or TypeScript `mcpResourceToFile`. For a Claude API content block, call Ruby `Anthropic::Mcp.resource_to_contents`, PHP `BetaMcp::resourceToContent`, Java `BetaMcp.mcpResourceContents`, Go `mcp.ResourceToBlock`, C# `BetaMcp.ResourceToContent`, or TypeScript `mcpResourceToContent`.